**"Build your first MCP server for Claude" quickstart**

"Build your first MCP server for Claude" is Anthropic's quickstart for writing an MCP server, a program that gives Claude callable tools. It produces about 50 lines of JavaScript and needs no build step. The server has one tool, `roll_dice`, runs on the developer's own machine, and gets connected to Claude Code, Anthropic's command-line coding tool, so the developer can watch Claude call it. Its intended readers have not built an MCP server before. Authentication, hosting and real tools come after this stage.